Finishing a conversation with an agent does not remove its transcript; deletion by the developer does. That persistence reflects how Claude Managed Agents (beta) treats sessions, namely as stateful resources. The product's zero data retention (ZDR) status is "Not eligible" for `/v1/agents`, `/v1/sessions`, and `/v1/environments`, except when Managed Agents is self-hosted under Legacy ZDR.